A solo founder building a coaching app has read about several Zoom technologies and is tempted to wire in all of them on day one. His product, for now, only has to let clients join a scheduled Zoom meeting with their coach. Two items on his list are webhooks and RTMS.

In the partner-built Zoom plugin for Claude, the `/build-zoom-meeting-app` skill treats both as conditional. The fifth and final step of its workflow says: "Add webhooks or RTMS only when the use case explicitly needs them." That step comes after Claude has confirmed the kind of session, routed to the Meeting SDK for actual Zoom meetings, pulled in platform references and considered the REST API.

Since nothing in the founder's described use case explicitly calls for either one, the skill directs Claude to leave both out. A stated requirement for webhooks or RTMS is what would bring them into the plan.